Two consultants at a marketing agency face different starting points. Jonas has direct access to one client's website traffic and search accounts. Lucía's client has only emailed her some downloaded files of the same kinds of data. They wonder whether one tool can serve both of them.

The Analytics & Search Console Skills plugin from Automations.app, in the Claude plugin marketplace, supports both routes. Its listing states: "Use official GA4 and Search Console APIs or work from exports." GA4 is Google Analytics 4, and Search Console is Google Search Console. Jonas can take the first route and use the official APIs of the two services. Lucía can take the second and work from the exported files, since the plugin offers exports as an alternative to the APIs.